Suppose a retrieval system that feeds documents to Claude must find the best possible matches, including across languages. Voyage AI by MongoDB's latest-generation text embedding model for top general-purpose and multilingual retrieval quality is `voyage-4-large`. If response time and spending are the priority, the model tuned for latency and cost is `voyage-4-lite`. For a balance of quality and efficiency, pick `voyage-4`. Size limits will not settle the choice: all three take a 32,000-token context and produce vectors of 256, 512, 1024 (the default), or 2048 dimensions.